Two environments mean two key listings after a database restore of self-hosted Claude Managed Agents, and five mean five. A restore revives worker keys that were revoked after the backup and drops those created after it, so each environment's keys need a look. Collect the IDs with `ant beta:environments list`, go to the top directory of the old archive, and pass each ID in turn to `cma-server-admin list-keys`:

```bash
echo "$ANTHROPIC_API_KEY" | ./cma-server-admin list-keys \
  -base-url http://127.0.0.1:8400 -env <env-id> -key-file - -all
```